Enterprise Data Controls is a feature set for workspaces that are eligible for Enterprise Frontier Safeguards (EFS, in beta) but use Anthropic-managed storage instead. It lets you use a customer-managed key (CMEK) and, on Claude Platform, turn off Anthropic Human Review. Anthropic continues to store the Sealed Safety Data, meaning encrypted prompts, responses, and model reasoning. For that reason the setup is not EFS and is not Zero Data Retention (ZDR).